**Q: New to this. I figured the sensible way to pick up my Claude Code session was to `cd` into its worktree folder and resume there, but I got "Could not re-enter your worktree." What went wrong?**

Launching from inside the worktree is the most common cause. `Could not re-enter your worktree <path>` on an interactive resume means Claude Code couldn't vouch for the worktree from where you launched it. The binding, which ties the session to that git worktree, is kept.

Read the rest of the message, since it names the fix. If it says `launch from the parent checkout` or `Run the resume from the project checkout`, launch from your main checkout instead; the worktree needs no recreation.